The top score on the 44 fully graded DeepResearch Bench II research tasks, 62.5%, was also the most expensive in Anthropic's comparison, at $6.10 USD per task. For $1.68 USD, Claude Opus 5.5 at `medium` effort finished 2.8 points behind. For $1.13 USD, Claude Sonnet 5.5 at `high` effort finished 5.2 points behind. Only tasks answered by all settings were counted. The leading setting was Claude Fable 5.1 at `high`.